Narrowing a cross-tool search by who wrote something, where it is kept, when it dates from or what kind of item it is can be done with five query filters. Sender or author is `from:`; channel, folder or location is `in:`; the date bounds are `after:` and `before:`; and content type (message, email, doc, thread or file) is `type:`. Claude extracts these from the query under the `search` skill of the enterprise-search plugin, which Anthropic publishes in anthropics/knowledge-work-plugins.